**Q: My Python connector for Claude does `if declared.get("upload"):` to see whether the client supports file uploads, and it never passes. Is Claude not sending the capability?**

That check fails even when the capability is there. For the experimental `io.modelcontextprotocol/files` MCP extension, a call declares upload support with the value `{}` under `"upload"`, and an empty dictionary is false in Python. Test the type of the value:

```python
can_upload = isinstance(declared.get("upload"), dict)
```

Here `declared` holds the extension's settings, read from the call's `io.modelcontextprotocol/clientCapabilities` metadata on MCP revision 2026-07-28 or later. The expression is `True` when the call declares `"upload": {}` and `False` when the key is missing. This form of the check was run with the low-level `Server` in `mcp` 2.3.0.